Claude Fable 5.1, when its prompt contains no nudge to finish the task, sometimes stops early in one of two ways. It may announce a next step without performing it ("Next, I'll …"), or it may request approval for a step that the original request already included ("Shall I apply this?"). The user then has to answer "continue" or "go ahead." That rhythm fits pair programming and other human-in-the-loop work, where a person takes part along the way, but it leaves some of the model's long-horizon capability unused.